# Where Sealed Safety Data goes while a storage change is pending

Under Enterprise Frontier Safeguards (EFS, beta), customer-owned storage places a workspace's Sealed Safety Data in a bucket in the customer's own cloud account. Storage changes are not immediate, and the destination of data in the meantime depends on where the workspace started.

The ordinary case is a workspace that has no bucket and gains one. Until the change takes effect, Sealed Safety Data from its requests might go to Anthropic-managed storage. For that reason, only test requests without sensitive data should be sent until new objects arrive under `slab/` or `safeguards-data/slab/`, and for 10 minutes beyond that. The extra time is needed because the change doesn't reach all of Anthropic's servers at once.

On Claude Platform, one starting point is exempt. When an existing workspace on Legacy Zero Data Retention (ZDR) receives its first bucket, Anthropic retains no more of its data during the wait than it would on Legacy ZDR.

A third case is a workspace that moves from one Amazon S3 bucket to another in a single save or request. New Sealed Safety Data can keep arriving in the old bucket for a while, but the move does not by itself route new data to Anthropic-managed storage. The old bucket, and Anthropic's access to it, should therefore be kept. Moving a workspace off EFS is delayed too.

The Claude Console's status label cannot settle the question. A bucket may read **Active** in **Storage destinations** ahead of the change taking effect, with no objects arriving yet.